To feed a weekly usage digest, an operations developer at a travel agency downloads every event from Claude's Compliance API and discards most of them in a loop, keeping only those about newly created chats.

The Activity Feed, `GET /v1/compliance/activities`, has a filter for this job. Activity-type strings such as `claude_chat_created` are values that its `activity_types[]` filter accepts. The developer passes `claude_chat_created` to `activity_types[]` and removes the homemade filtering loop. Other supported activity-type strings go into the same filter when the digest needs different events.

The key sent in `x-api-key` must carry `read:compliance_activities` or the read-only audit scope `read:org_audit`; otherwise the call returns a 403 `permission_error`. A Console Admin API key created while the Compliance API was not enabled lacks `read:compliance_activities`.